**When a Claude API rate limit seems too low**

Rate limits on the Claude API follow an organization's usage tier, a level that goes up on its own, through Tier 4, once thresholds are met in the course of API use. Someone who suspects that their limit is too small can therefore open Settings > Limits and read off the current tier. This check is the relevant step for developers who are running into 429 errors and are concerned about their rate limit.